Two teammates test the same documentation plugin on their laptops, and both get cut off by a rate limit. Oskar's interrupted run shows graded results, while Mei's shows a zero and a warning. They wonder whose setup is broken.

The difference comes from their Claude Code versions. `claude plugin eval`, which scores a plugin against test cases, requires v2.1.269 or later, and its handling of API errors changed at v2.1.299. Before v2.1.299, a run that ended on an API error was graded on what it had produced. From v2.1.299, such a run scores 0 with no grader results, stderr shows "ended on an API error and scored 0 without grading", and the command exits non-zero.

Oskar, who is on the older version, can check it and upgrade:

```bash
claude --version
claude update
```